Marcus is three weeks into a job as a loan officer and types quickly, sometimes too quickly. He likes the idea of handling his nCino Mortgage pipeline by chatting with Claude, but he worries that one careless sentence could set off something damaging before he notices. nCino Mortgage LO MCP, the Claude marketplace plugin for that pipeline, has a safeguard for this case. Its listing says that destructive actions are flagged so that Claude prompts for confirmation before they run. If Marcus asks for something that the plugin has flagged as destructive, Claude asks him to confirm first. The prompt is tied to flagged destructive actions; the listing doesn't claim it for every request. The stated purpose is "so your compliance controls stay intact."